`Anthropic::FilePart.new(content, filename: "notes.txt", content_type: "text/plain")` is the form that the Anthropic Ruby SDK uses for uploading in-memory data to the Claude Files API. The first argument is the content itself. `filename:` supplies a name for the file, and `content_type:` states its type. The part is passed as `file:` to `client.files.upload`, which runs without a beta header on SDK 1.64.0 or later.

```ruby
content = "Release checklist: tag, build, publish."

file = client.files.upload(
  file: Anthropic::FilePart.new(content, filename: "notes.txt", content_type: "text/plain")
)
```